To practice deciding which work to keep and which to give to AI, a learner can take something small and real, like an email that needs drafting or a meeting that needs planning, and talk it through with Claude. The result is a simple plan that assigns the work according to what the person does well and what the AI does well. This activity is the Delegation exercise, "Analyze tasks with an AI assistant," in Claude Academy's AI Fluency Framework Foundations course.